**Q: I like to start my morning by seeing which stocks jumped, which ones fell and what everyone's trading. Can the Alpha Vantage server for Claude show me that, and maybe how markets abroad are doing too?**

It can. The Alpha Vantage MCP Server, listed in the Claude marketplace, gives access to the top gainers, the top losers and the most active tickers. For markets around the world, it covers 200+ global market indices. If you follow exchange-traded funds, it also provides ETF profiles and sector allocations, which show how a fund is divided among sectors of the market.